**Fact-checking an eval rubric**

Fact-checking a rubric means confirming, against documentation or code, any criterion that asserts something verifiable before the criterion is built into an eval's grader. "The API returns field X" is a typical claim of that kind. The step applies to evals for Claude-powered apps because a rubric, the list of criteria used to score outputs, is itself generated text. It is as prone to hallucination, meaning invented detail, as any other generated text.